# Uploading files with the Anthropic TypeScript SDK

The Anthropic TypeScript SDK (`@anthropic-ai/sdk`) accepts four kinds of value wherever a request parameter expects a file, such as `file` in `client.files.upload()`: a web `File`, a `Response` returned by the built-in `fetch`, a Node `fs.ReadStream`, or whatever the `toFile` helper returns.

## Step 1: Pick the form that matches your data

Bytes already in a `File` or behind a URL can be passed as they are. A `Buffer`, a `Uint8Array` or a stream can be wrapped with `toFile`, a named export of the package whose result you await.

## Step 2: Decide the content type

A `File` or `Response` handed over directly keeps the content type it already carries. An upload without a type, a stream for instance, goes out as `application/octet-stream`. Setting `type` in `new File()` or in the third argument of `toFile()` lets you choose.

```typescript
import fs from "node:fs";
import Anthropic, { toFile } from "@anthropic-ai/sdk";

const client = new Anthropic();

// A File with an explicit type
await client.files.upload({
  file: new File(["my bytes"], "file.txt", { type: "text/plain" })
});

// A fetch Response, sent with its own content type
await client.files.upload({
  file: await fetch("https://somesite/file")
});

// A stream, wrapped so that it is typed as JSON
await client.files.upload({
  file: await toFile(fs.createReadStream("/path/to/file"), undefined, {
    type: "application/json"
  })
});
```

## Step 3: Expect failures as typed errors

If the SDK cannot reach the API, or the API answers the upload with a 4xx or 5xx response, the call throws a subclass of `Anthropic.APIError`. Its `status` and `headers` properties describe the response. When no response arrived, both are `undefined`, so read headers with optional chaining, as in `err.headers?.get("retry-after")`.